A help desk technician at an insurance broker went looking for a new hire's Claude data on a Windows 10 PC and didn't find it where it sat on longer-serving colleagues' machines. The firm runs Claude Desktop as a third-party (3P) deployment.

The location had moved for new profiles. Claude Desktop v7.37095.0 (2026-11-24) changed third-party deployments to keep the data of a new Claude profile outside the app package, in:

```
%LOCALAPPDATA%\Claude-3p
```

The change covered Windows 10 (21H2 and later) and Windows Server 2022, except in the Microsoft Store version of the app. Existing Claude profiles stayed where they were, which is why colleagues' machines looked different. The technician's troubleshooting notes need both cases: the new folder for profiles created from that release on, and the earlier location for existing ones.